**Pre-mortem: three ways a Go service could go wrong after leaving Claude Opus 4.6**

A pre-mortem imagines that a migration has already failed and asks why. This one covers a Go service that calls Claude Opus 4.6 through the Messages API and runs a separate batch job, with Claude Opus 5.6 as the target model.

**The bill rose although every request succeeded.** Someone once set `Speed` (the Go field for `speed`) to `"fast"` and never removed it. Claude Opus 4.6 can accept `speed: "fast"` and run at standard speed, so the setting went unnoticed. Wherever Claude Opus 5.6 has fast mode, the same requests are billed at premium prices. Claude Opus 5.6 has fast mode on Claude Models on Google Cloud (Anthropic managed) and Claude Models on Google Cloud (Google managed).

**Requests failed outright.** The same leftover setting causes a different failure elsewhere. When fast mode isn't available for a Claude Opus 5.6 request, `speed: "fast"` returns an error. Availability should therefore be checked before the model ID changes.

One edit prevents both outcomes when standard speed is the goal: remove `Speed` from the request, and remove the `fast-mode-2026-02-01` beta header if the client sends it.

**The batch job was rejected.** It set `MaxTokens` (the Go field for `max_tokens`) to 200,000 and relied on the `output-300k-2026-03-24` beta header. Claude Opus 5.6 returns an error for any batch request above 128,000, and the header doesn't lift that cap. Prevention means asking for 128,000 tokens or fewer.

The team's action list is a search of the codebase for `Speed`, both header strings, and each batch `MaxTokens` value.